Elena maintains a community Git repository of Claude add-ons for teachers, and contributions keep arriving. It now holds 850 packages, and she wants to know how much room is left. One enthusiastic member also asks how many such collections he can connect to Cowork.

Elena's repository works as a Cowork marketplace, a collection from which people install plugins, and three default limits apply. The marketplace repository archive can be up to 512 MB. Each marketplace you add can hold up to 1,000 plugins. A person can add up to 25 marketplaces. Elena therefore has room for 150 more plugins, provided the repository archive stays within 512 MB. The member can add her repository and up to 24 others by selecting **Add marketplace** on the Plugins page under **Customize**.